Mei-Ling rolls out settings to a hospital's analytics team with a deployment tool. Afterward, Claude Desktop on every Windows laptop fails to reach the remote host, and the error details show the SSH program under `C:\Windows\System32\config\systemprofile`, a folder none of the analysts use.

She was configuring a per-user OpenSSH client, which Claude Desktop 4.4212.0 or later finds through an `sshClientPath` value that starts with `%LOCALAPPDATA%\`. A path in another account's folder means that the tool that wrote the value expanded the variable instead of leaving it as text.

She rewrites the value in `HKLM\SOFTWARE\Policies\Claude` as `REG_SZ`, not `REG_EXPAND_SZ`:

```
%LOCALAPPDATA%\Programs\Git\usr\bin\ssh.exe
```

Then she reads it back from the registry to confirm that it wasn't expanded, and has users quit and reopen Claude Desktop, because a running app can keep using the old client.